**I read that World Wide Technology has a pre-sales app made with Claude. Who built it, and is every seller already using it?**

Business users at World Wide Technology (WWT) built most of the new pre-sales application with Claude. It had not yet reached all sellers when Anthropic's case study was written: WWT was taking it through security review so it could go to sellers across the company. Chad Bockert, SVP of WWT's AI Transformation Office, saw it as a growth story more than an efficiency one. His reasons were that it gives sellers a different way to show up with their customers, and that it is the kind of project that "would have never made a priority list."